Does a truncated row drag down a version's average in a hillclimb eval? It does not. Rows with `status:truncated`, along with failed attempts recorded in `errors.jsonl`, are kept out of the means entirely. They stay visible through a badge reading "WARNING N not scored" in `report.html`. Behind that badge is a tally with a `total`, a `truncated` count and a per-error-class count map named `by_class`, stored in the hillclimb/v2 `state.json` as `Variant.errors`.

```ts
{ total: number, by_class: { [cls]: number }, truncated: number }
```